`image_dimensions_too_large` is an error code that the Anthropic Python SDK added in version 2.12.0, released on 2026-11-20. Version 2.15.0, released on 2026-11-30, added two more codes, each tied to a particular area: `api_key_requester_unconfirmed` for the Admin API, and `user_profile_cleared` for workspace updates.